A Claude API developer choosing a web tool version under Zero Data Retention (ZDR) should check whether the version performs dynamic filtering. That feature depends on an internal code execution step, which keeps web search and web fetch from being ZDR-eligible by default in versions `_20260209` and later. The versions that qualify for ZDR as they stand are the basic ones: `web_search_20250305` for searching and `web_fetch_20250910` for fetching.